### Fullscreen rendering and notification placement

Fullscreen rendering in Claude Code gives notifications a row of their own, separate from the custom status line. The status line is the bar at the bottom of the interface that displays the output of a shell script configured under `statusLine`. Outside fullscreen rendering the layout is different: Claude Code shows notifications on the same row as the status line, so the script's text and the notifications share that space.